A maintenance lead is ranking machine stoppages by lost minutes and finds one that ends before it starts. Another file carries dates in the future, and a defect report names a different part than its work order.

The consolidated dataset contract of the claude-for-manufacturing plugin (anthropics/claude-plugins-official) records such failures in the `integrity_flags` column. A row flagged `end_before_start` or `duration_mismatch` has its minutes held out of every minutes total and out of the minutes ranking. It still counts as an event, and the exclusion is stated with the row.

A `future_timestamp` flag makes the originating system's `as_of` time untrusted, so no age or "data as of" is stated from it. With `ncr_part_differs` or `ncr_dated_before_wo`, the part label or date on the NCR (nonconformance report) is not used for same-part history or to date a defect, and both values are shown.